**Forum answer: "Can I manage all our Claude Tag domain rules from a script?"**

> We're on Claude Enterprise and trying the Claude Tag API beta. Our Bundles have allow and block entries for various hosts. How far does the API go for editing them?

Quite far for routine edits, with four things to know before you commit to the script.

For narrowing or broadening which requests an entry matches, an update is enough. You send the entry's `apr_` ID, its Bundle's `capp_` ID and just the fields that should differ. Whatever you leave out stays as stored, and the ID doesn't change, so anything in your tooling that references the entry continues to point at it. A list that you do send replaces the stored one.

Flipping the action is a bigger request. Turning an allow entry into a block entry, or the reverse, requires more fields than an edit to the match does. Give that case its own code path and check the domain fields and rules reference for what it needs.

Next, confirm that the API can make your changes at all. Certain organizations can't add or update domain entries; those that store data outside the US are among them. Separately, certain Bundles can be changed only in claude.ai, and the Bundle attached by an on-call setup is one. Your script will need to skip such Bundles and leave them to someone working in claude.ai.

Finally, consider where Claude's sandbox (the channel's environment) runs. Domain entries take effect through Agent Proxy, Claude Tag's network layer. If you use a self-hosted environment, its traffic might go around the proxy, and then even a correctly updated entry may not govern those requests.